Computational chemists at a HIPAA-enabled university center keep their simulation files on workstations and a remote server. They have been running scripts there by hand and pasting the output into Claude, and they ask Ilse, an Owner, for something better.

In a HIPAA organization that has set up Claude Science, the beta feature that adds scientific research tools to Claude, an Owner can also let members run code on their own computers and over SSH. This is an extra choice that rests with an Owner such as Ilse. It suits the chemists because Claude Science can run large jobs where the data is, on a lab machine or cluster.

The HIPAA warnings still hold. Claude Science is used at the organization's own risk and isn't covered under the Business Associate Agreement (BAA), and protected health information must be kept out of it.